After tightening folder permissions on his workstation, a systems administrator finds that part of a Claude Code plugin no longer loads. The files haven't moved, but Claude Code reports `path escapes plugin directory`, and the message ends with `EACCES`.

That error covers paths Claude Code couldn't confirm are inside the plugin directory as well as paths that lead outside it. An `EACCES` ending calls for a permissions fix: he restores his execute permission on every directory leading to the file or folder the path names. He works in this order:

1. He checks the directories above the path.
2. He follows each symlink he reaches and checks the directories leading to where it points.

The second step matters because those directories can lie somewhere other than above the path as written. This fix is for `EACCES`; any other error code has its own causes and steps.